**What Anthropic Support handles for OneLogin email mismatches**

Anthropic Support takes over a OneLogin email mismatch in four cases: SCIM provisioning and single sign-on attributes appear identical but people still can't access their Claude seats; the admin needs confirmation of the email Claude recorded during SCIM provisioning for specific people; ghost accounts (wrong-email seats) or rogue free organizations need cleanup; or out-of-seats errors occur despite available contracted seats. The request should include the organization's domain, the affected person's email and screenshots of the attribute mappings. Enterprise plans and Console organizations using SCIM are in scope.